**Which teams did a targeted survey reach?**

*For a survey that wasn't sent org-wide, where does Claude's compliance feed list the audience? And are department names cleaned up or normalized?*

Three arrays on the `claude_survey_created` activity, returned by `GET /v1/compliance/activities`, describe the audience. `audience_group_ids` lists tagged group IDs in the form `"rbac_group_01HX..."`. `audience_departments` and `audience_cost_centers` list the values the admin selected. Those values are not normalized: they appear exactly as your organization's identity provider sends them through SCIM, so compare them against the strings your provider uses. If the survey didn't target by department, `audience_departments` is empty, and the same goes for `audience_cost_centers` when cost center wasn't used. All three fields are optional on the record.